A front-end developer selects a model in claude.ai/code, sends a message, and the turn fails with `This model needs a newer version of Claude Code`. She asks the infrastructure lead, Dmitri, what needs updating.

Their sessions run in a Claude Code self-hosted environment, in public beta on Team and Enterprise plans, where runners inside the company network start each session. The error means the Claude Code version that those runners start sessions with is older than the session's model requires, so the API rejects the request.

The fix belongs to Dmitri, who upgrades the runners to the version that the message asks for, or a later one. Until the upgrade is done, developers can keep working by picking a different model in the session.